Before a team releases its own code as open source, the repository history should be free of embedded credentials, customer data and proprietary or confidential code. The release also needs a correct LICENSE file, a NOTICE file listing attributions required by Apache-2.0 and other licenses, and third-party license texts bundled where required. Trademark and brand policy for the project name is a separate question from the copyright license. These confirmations, alongside license compatibility, make up the outbound check in `/oss-review`, part of the ip-legal plugin in Anthropic's claude-for-legal.